**Troubleshooting: programmatic tool calling isn't available in my setup**

Programmatic tool calling, where Claude runs code in a code execution container and that code calls your tools, works only on certain combinations of API, platform and model. When you can't get it working, rule out these availability causes.

**You're building on Managed Agents.** The feature isn't available there. It's a Messages API capability, so the workflow has to send Messages API requests that include the code execution tool.

**The model is Claude Haiku 4.5.** This case is easy to misread, because Claude Haiku 4.5 does accept `code_execution_20260120` and later tool versions. Accepting the tool version doesn't give it programmatic tool calling, which it doesn't support. To stay in the Haiku family, switch to Claude Haiku 5.5, the only Haiku model listed. It's supported on the Claude API, Claude Platform on AWS, Claude Models on Google Cloud (Anthropic managed), and Microsoft Foundry (hosted on Anthropic).

**You're pairing a Mythos model with Claude Platform on AWS.** No Claude Mythos model is listed for the feature on that platform. Either move to the Claude API, Claude Models on Google Cloud (Anthropic managed), or Microsoft Foundry (hosted on Anthropic), which all support Claude Mythos 5.2, Mythos 5.1 and Mythos 5, or pick a model that Claude Platform on AWS does list: Claude Fable 5.2, Fable 5.1 or Fable 5; Claude Opus 5.6, Opus 5.5, Opus 5, Opus 4.8, Opus 4.7, Opus 4.6 or Opus 4.5; Claude Sonnet 5.6, Sonnet 5.5, Sonnet 5 or Sonnet 4.6; or Claude Haiku 5.5.

**The code execution tool version is too old.** Versions before `code_execution_20260120` don't meet the requirement. After fixing the setup, inspect the `caller` field to confirm that a call was programmatic.